**I grab the last content block of a Messages API response as Claude's answer. That's always where it is, isn't it?**

Not always. Models that think can emit several text blocks in one turn, long answers can also arrive in several, and the answer is not always in the last one. Reading only the final block can drop it. Join every text block of the final turn instead, as the Claude Cookbook's zoom-tool loops do in Python:

```python
answer = "\n".join(block.text for block in response.content if block.type == "text")
```

Here `response` is the object returned by `client.messages.create`. The `block.type == "text"` filter skips other content, such as `tool_use` blocks. In the Cookbook's manual loop, this join is the last step, reached after the checks for paused turns, tool calls and token-capped turns with no text.